`~/.claude/history.jsonl` is where Claude Code records the prompts you've typed, each with a timestamp and project path. The file powers up-arrow recall, `Ctrl+R` history search and `!` shell-command completion. Claude Code keeps it until you delete it. One exception applies: when the HIPAA configuration applies to your sessions, each retention sweep removes the entries older than `cleanupPeriodDays`.